**Q: Two items on my Claude API latency list don't fit a timing test: one affects how our traffic is shaped, the other adds a limit on long tasks. Where does the evidence come from?**

Each has its own route. For the change that acts on the shape of traffic, measure from your logs. For the limit, do a count on runs you have already recorded.

The count matters because a stop that fires costs an answer, so you want to know what the limit would do to real tasks. Neither route replaces the quality check: a limit, like any other latency change, is a win only once your eval shows that quality held and a measurement shows that the wait fell on this workload.